A standalone Claude Console test organization is enough for trying out the Compliance API's Activity Feed, provided the organization is eligible. No Claude Enterprise organization is needed for this narrower test. An organization admin enables the Compliance API on the test organization, creates a new Admin API key, and uses that key to query the feed. Testing every endpoint, including chats, files, projects, and sessions, takes a Claude Enterprise sandbox instead.